**Recognizing the first stored setting on a Claude Tag channel or workspace**

A Slack channel can be set up in Claude Tag with no settings at all, for example when Claude is first used there, a person adds Claude, or the API sets it up. A workspace in which Claude was never used is a similar case, except when connecting its Enterprise Grid set it up. If no setting was stored and no Bundle attached before your request to the beta Claude Tag API (Claude Enterprise organizations only), the Activity Feed signals this in the `ccr_agent_updated` event. The marker is `is_virtual`, listed in `updated_fields` with the changed settings although it isn't a setting.